**I installed the Zoom plugin for Claude from knowledge-work-plugins. The Windows Meeting SDK skill is something I call myself, like the slash workflows, right?**

No. The `zoom-meeting-sdk-windows` skill in the partner-built Zoom plugin is marked `user-invocable: false` in its frontmatter, the metadata block at the top of its `SKILL.md`. The same block lists five trigger phrases:

```yaml
user-invocable: false
triggers:
  - "meeting sdk windows"
  - "windows meeting sdk"
  - "windows meeting bot"
  - "c++ meeting sdk windows"
  - "custom ui meeting windows"
```

The plugin's explicit slash workflows are separate skills, such as `/start`, `/setup-zoom-oauth`, `/build-zoom-meeting-app`, `/build-zoom-bot` and `/debug-zoom`.